**Q: I heard that Felt comes with its own public data and that Claude can use it through the plugin. True?**

Yes. The Felt Maps listing on the Claude marketplace says the Felt MCP server lets Claude "tap into Felt's curated library of public datasets covering boundaries, demographics, infrastructure, and climate." Those four subjects are the ones the listing names for the library. Felt is the GIS platform behind the plugin, used for creating, analyzing and sharing interactive maps. The public library is listed in addition to the other ways of bringing in data, which are uploading files and querying connected databases and storage such as BigQuery or PostgreSQL.